Archive Federation Rule is the beta Claude API operation that archives a federation rule. It is a `POST` request to the rule's path with `/archive` appended:

```
POST /v1/organizations/federation_rules/{federation_rule_id}/archive
```

The request requires an OAuth access token with the `org:admin` scope, which comes from `ant auth login --scope org:admin` or from a workload identity federation rule. Admin API keys are not accepted.